A bicycle-rental chain has an agent on Managed Agents that plans overnight van routes for rebalancing its docks. The plans feel shallow, so the developer hunts through the agent's configuration for somewhere to type a number of reasoning tokens, as an older script did with `budget_tokens`.

No such place exists. Setting that number is extended thinking, a deprecated feature, and a thinking budget can be set only on the Messages API. With Managed Agents, the developer sets effort on the agent's model instead.

Managed Agents handles thinking on its own. On Claude 4.5 models it turns on manual thinking with a fixed budget that the developer can't change, and on newer models it uses adaptive thinking. The older script can keep its `budget_tokens` only as a Messages API call on a model that supports it; Claude 4.7 and later return a 400 error.